Saving the lead agent of a ferry-timetable assistant fails with a 400 validation error. The developer compares definitions and spots one difference: the tide-lookup helper, listed only for background workflow runs, fixes where its inference runs, while the other agents leave that open.

Claude Managed Agents (beta) requires agreement on inference geography, set as `inference_geo` in the `model` of an agent definition. Two arrangements are valid. Either the lead and every agent in both `subagents.predefined_agents` and `workflows.predefined_agents` pin the same geography, or none of them pins one. A mismatch in either list is rejected.

The developer can remove the helper's pin or add the identical pin everywhere, then update the lead to reference the changed versions. The check runs again when an override at session creation changes any pin, so a saved agent can still fail there. Amazon Bedrock lacks the `multiagent_20261001` type that defines these lists.